# Pre-release checklist for a desktop app that signs in with Claude

Work through these items before shipping a desktop app that uses signing in with Claude on Claude Platform.

1. **Confirm that beta software is acceptable for this release.** Signing in with Claude is a Beta Service, meaning prerelease software. It is provided under your agreement with Anthropic, such as the Commercial Terms of Service, and under the Service Specific Terms. Endpoints, parameters, and behavior can all change while the beta lasts, and the feature might not be suitable for production use.

2. **Match the flow settings to the supported values.** The response type is `code`, the response mode is `query`, and the code challenge method is `S256`. The two grant types are `authorization_code` and `refresh_token`. The published configuration (the discovery document) also has `authorization_response_iss_parameter_supported` set to `true`.

3. **Check the callback registration.** A desktop or CLI app can listen on `localhost`, `127.0.0.1`, or `[::1]`, whichever client type it is. If the port isn't fixed, the registered address needs an asterisk in the port position, as in `http://localhost:*/callback`. The `redirect_uri` sent in the request then carries the real port number.

4. **Know which algorithm signs your ID tokens.** An ID token identifies the person who signed in. The field `id_token_signing_alg_values_supported` shows `ES256` and `RS256`, but a given app uses just one of the two.

5. **Enable refresh tokens if the app needs them.** An app created for sign-in begins with `openid`, `email`, and `profile` turned on. The `offline_access` scope, which yields a refresh token representing the other requested scopes, has a prerequisite: open the app's **Permissions** tab and turn on **Offline access** before requesting it.